You have an error message from a Claude Enterprise MCP tunnel and need its fix. Ask where you read it. Text from `kubectl -n mcp-tunnel logs job/mcp-tunnel-setup` on Helm is a setup error. Text printed by the `doctor` diagnostic command or logged by the tunnel client is a tunnel client error. What the proxy logs following a failed `local proxy` check is a proxy error. The fourth lookup group covers errors in claude.ai.